A C# team building a library reference-desk agent has two kinds of instruction to place. The lending rules never change. The notice that the third floor is closed for painting arrives partway through a session. They want to know whether both belong in the same slot.

Claude Managed Agents (beta) keeps them apart. The lending rules go in the agent definition's `system` field, which sets the top-level system prompt. That field is spelled `System` in C# and Go and `system_` in Ruby.

The closure notice goes in a `system.message` event, available on models that support it. The server appends the event's content to the session's system context as a `role: "system"` turn. The top-level prompt is not replaced, so the lending rules remain in place and the notice is added to them. The notice applies to the accompanying turn and every turn that follows.